The `start` skill in Anthropic's productivity plugin builds its first memory from the user's actual task list. It calls that list "the best source of workplace language" and explains: "Real tasks = real shorthand." Claude begins by asking where the user keeps todos and offers three possibilities: a local file such as TASKS.md or todo.txt, an app such as Asana, Linear, Jira, Notion or Todoist, or a notes file.